**`errored`: causes, cost and where the details are**

An outcome of `errored` in the results of Claude's Message Batches API means that the request encountered an error and a message was not created. Possible causes include an invalid request and an internal server error. You aren't billed for such a request. To learn what went wrong, read `result.error`, which is set to the standard error shape of the Claude API.